When a user wants to explore a visual design choice, such as how a component looks, how a layout is arranged, or how spacing, color, typography, animation or responsive behavior should work, Claude can build an interactive single-file HTML explorer for it. The template meant for that kind of request is design-playground. It is one of the templates in the playground skill of the Playground plugin, which lives in the anthropics/claude-plugins-official repository on GitHub.